**Before and after: refactoring a one-line response reader (Claude Messages API, Python SDK)**

A prototype often begins with a function that pulls out text and nothing else:

```python
def read_reply(response):
    return next((block.text for block in response.content if block.type == "text"), "")
```

The expression itself is sound. It yields the text of the first text block and falls back to an empty string when no text block exists. What the function lacks is a look at `stop_reason`, the field that says why Claude stopped generating. Checking it on every response and routing each value to its own handler is the recommended habit. This version is for requests without Resumable Messages (beta):

```python
def first_text(response):
    return next((block.text for block in response.content if block.type == "text"), "")

def with_notice(response):
    text = first_text(response)
    if response.stop_reason in ["max_tokens", "model_context_window_exceeded"]:
        if response.stop_reason == "max_tokens":
            note = "[Response truncated due to max_tokens limit]"
        else:
            note = "[Response truncated due to context window limit]"
        return f"{text}\n\n{note}"
    return text

def read_reply(response):
    match response.stop_reason:
        case "tool_use":
            return handle_tool_use(response)
        case "max_tokens" | "model_context_window_exceeded":
            return with_notice(response)
        case "pause_turn":
            return handle_pause(response)
        case "refusal":
            return handle_refusal(response)
        case _:
            return first_text(response)
```

The three `handle_*` functions are yours to write. Here the token-limit and context-limit cases share `with_notice`, which picks the note that matches the cause and leaves text untouched for any other stop reason.

One gap remains. `case _:` catches more than `end_turn`: every value without its own branch is treated as a complete response. If the application adopts structured outputs or strict tools, give `schema_enforcement_failed` a case that discards the response and skips its tool calls.